**I believed run events skip webhooks, so I assumed I'd hear nothing about a run's threads. What reaches me, and where?**

Threads behave differently from the run itself. In Claude Managed Agents (beta), the `workflow_run.*` events of a workflow run (the execution of an agent-written program) don't trigger webhooks, but the server sends thread webhooks for a run's threads as for any child thread.

On streams, four events of a run's thread also arrive on the primary stream, which is the session's event stream:

- `session.thread_created`
- `session.thread_status_running`
- `session.thread_status_idle`
- `session.thread_status_terminated`

The thread's message events stay on its own stream, so read or stream that thread to see them.